A developer running `claude-haiku-5-5`, `claude-sonnet-5-5` or `claude-sonnet-5-6` can have the Claude SDK retry refusals on another model. The same holds for `claude-opus-5`, `claude-opus-5-5` and `claude-opus-5-6`, for `claude-mythos-5`, `claude-mythos-5-1` and `claude-mythos-5-2`, and for `claude-fable-5`, `claude-fable-5-1` and `claude-fable-5-2`. Together these form the supported model list for client-side fallback, a feature in beta that runs as middleware inside the SDK.